Recruiters at a staffing firm share interview-question templates, which the firm's Model Context Protocol (MCP) server publishes as MCP prompts. The developer of their hiring assistant fetches a template with his own MCP client, but the messages come back as MCP types and he has been rebuilding each one before sending it to Claude.

The Anthropic SDK's client-side MCP helpers include one that puts MCP prompt messages into Claude API message format. In Python it is `mcp_message(message)`, applied to each message:

```python
from anthropic.lib.tools.mcp import mcp_message

prompt = await mcp_client.get_prompt(name="my-prompt")
response = await client.beta.messages.create(
    model="claude-opus-5-6",
    max_tokens=1024,
    messages=[mcp_message(message) for message in prompt.messages],
)
```

Go's `mcp.ToMessage(message)`, PHP's `BetaMcp::message($message)` and Ruby's `Anthropic::Mcp.message(message)` are the equivalents there. TypeScript uses `mcpMessages(messages)`, C# uses `BetaMcp.Messages(messages)`, and Java uses `BetaMcp.mcpMessages(messages)`.